**Export and import between computers**, the Claude for Government setting that lets members move Claude Desktop data to another machine, is turned on in the admin portal. Open the portal in a web browser, not in Claude Desktop. Go to **Settings**, then **Config**, then **Product availability**, and open the setting. Turn the switch on and select **Save changes**. Keep in mind that the zip file members export is not encrypted.